**Output usage higher than the limit that was set**

Grace reviews API usage for a market research firm. In a bulk run, every request had an output limit of 1,000 tokens, yet one result reports more than that, and she is about to file a bug.

The firm uses the Message Batches API (beta endpoint `POST /v1/messages/batches`), and the request in question uses server tools. The `max_tokens` value in a request's `params` applies to each call to the requested model, not to the request as a whole. A request that uses server tools can call the model more than once, so `usage.output_tokens` can exceed `max_tokens`. The result she found is consistent with that rule. For her estimates, Grace should not treat `max_tokens` as the total output for requests that use server tools, and she should read the actual figure from `usage.output_tokens`.